**Worked Example: Reviewing an Electron Meeting App Plan Against the Zoom Plugin's Guide**

Suppose a developer drafts a plan for adding the Zoom Meeting SDK to an Electron app. The plan adds the Meeting SDK Electron package and native artifacts, wires the preload and main process APIs for SDK invocation, writes handlers for init, auth and join, and sends raw data from the app to another service. The developer compares it with the Setup Guide in the meeting-sdk skill of the partner-built Zoom plugin, found in Anthropic's knowledge-work-plugins GitHub repository.

The guide will not install anything for the developer, since its stated focus is integration structure and not one-click install scripts. It serves as a list to check the plan against.

Measured against the five-step minimal setup checklist, the plan covers step 1 (the package and native artifacts), step 2 (preload and main process APIs) and step 4 (app-level init/auth/join lifecycle handlers). Two steps are missing. Step 3 asks for a secure backend endpoint for generating JWTs, meaning JSON Web Tokens. Step 5 asks for structured logging around SDK callbacks and error codes. The developer adds both.

One item remains: the raw data sent to the other service. The guide's security baseline says that any raw data transport must be gated with encryption and access controls, so the developer revises the plan to put both protections on that transport.